Someone browsing the Claude marketplace on claude.com for a way to link agents to company data would find a plugin carrying the tagline "Connect AI agents to enterprise data & context." That plugin is DataHub. Its listing offers an "Add to Claude" button, and the capabilities it describes all come from DataHub's MCP server, which supplies the tools that agents call.